Looking up Twilio APIs from inside Claude or Claude Code is possible without a sign-in when the Twilio plugin is used. Reading documentation is also the only thing that this plugin does, according to its listing on the Claude marketplace. A question about how to send an SMS message, for example, leads Claude to the relevant API, parameters and code samples in Twilio's documentation.